Suppose a team has spent a week adding items to a shared tracker and you want a recap without reading every row, or the month has turned over and the old rows need to go. Both jobs can be handled by asking Claude in the conversation: try "Summarize what the team added this week" or "Clear last month's entries." This works when the tracker is a custom artifact in Claude (an interactive page built for your request) that saves entries, a capability that needs a paid plan.